A construction firm labels its Claude projects by job site, copying site names from its scheduling software. One morning two updates fail with `400`, and the developer assumes both have the same cause.

The updates set project tags, a beta feature of the Claude Admin API (beta header `ce-project-tags-2026-10-09`), where each tag has a key and a value. Reading `error.details.error_code` shows two different problems.

The first response says `invalid_tag_value`. A value breaks one of the rules for tag values, and the remedy is to send a value that follows them. The second says `tag_key_archived`. In that case the tag key itself is archived, so the error concerns the key named in `tags`. The developer corrects the site name for the first request and looks at the archived key for the second.